**Briefing: what the Euromonitor Passport listing claims for its Claude connector**

*Audience.* The Euromonitor Passport connector for Claude is designed for professionals in consulting, marketing, research, strategy, and insights roles.

*Function.* These users bring market questions to the connector, and it answers in natural language. The answers rest on Passport's proprietary data and expert analysis. They come with traceable citations, which are references that point to the Passport material behind an insight so that the reader can verify it there.

*Claimed benefits.* The listing in the Claude marketplace names three key benefits, and each is the listing's own claim:

- **Speed.** The listing says the connector will "Cut the time spent finding and validating data, and move from question to decision faster."
- **Shareable answers.** In the listing's words, "Share with confidence: every response includes traceable citations to Passport sources."
- **A single workspace.** The listing states, "Stay in your workflow: research, analysis, and drafting all happen in one place."

*How the claims connect.* Citations appear both as a described function and as a claimed benefit. The listing says that users receive clear, sourced answers without leaving their workflow, and that they can follow the citations back to the underlying Passport source to validate every figure before using it. The time-saving claim names two activities, finding data and validating it, and the citations are the route the listing offers for validation.